When a Claude API task needs a limit measured in seconds, there is one hard mechanism and one soft one. Ending the task from the application's code once the allowed time passes is a task timeout, which counts as a stop because it is enforced and invisible to the model. Letting the model read a clock so that it adjusts its pace means showing it the elapsed time, which counts as a signal because it is visible and unenforced.